A finance partner is asked to forecast the cost of automated pull request review, fixes and sign-off for forty repositories. She needs to know what drives the bill and where she can cap it.

Pricing for Anthropic's Claude Ship is usage-based. Admins can set spend limits for two of its agents, Code Review and PR Steward. To size the cost, Anthropic suggests piloting on a few repos with caps set first.

The third agent, Claude Approvals, has no base charge, yet its policy can produce two costs. Classifiers in a policy are billed on the tokens they use. A policy that uses Claude's review triggers a billed Code Review, even in observe mode, where Claude Approvals posts decisions but approves nothing. She asks the admin to set caps, pilot a few repos, and report which policies use classifiers or Claude's review.